**Identifying the signer behind 1dff5fe4**

While decoding a signature line by hand, a developer at a podcast-transcription service finds that the first 4 bytes read `1dff5fe4` in hex and wants to know whose key that is.

Those bytes are the `key_hash`, the selector that matches a signature to a key on a checkpoint, the signed summary of the Access Transparency transparency log (in beta, available to eligible customers through the Compliance API). This one belongs to the current ECDSA signing key, which has been signing since 2026-08-17:

```text
key hash:    1dff5fe4
fingerprint: 1dff5fe420d49743fe444a04fc17f818eea856699dec2ebbc24df15602c74a58
algorithm:   ecdsa_p256_sha256
```

A key hash is only the first 4 bytes of the fingerprint and is not an identity, so the developer compares the full SHA-256 fingerprint of the key in hand. With the key confirmed, the rest of the decoded value is an ASN.1 DER ECDSA P-256 signature over the SHA-256 of the note body.